**I figured a fresh connection resets any pending approvals on a Claude Managed Agents session, so my Go reconnect path skips them. Correct?**

It isn't. Paused tool calls survive a reconnect, and your client answers them as it does in the regular stream loop. A paused call is an event whose `EvaluatedPermission` is `anthropic.BetaManagedAgentsAgentEvaluatedPermissionAsk`. Look in the history from `ListAutoPaging` too: an `ask` there with neither a confirmation nor a result still needs your answer.

Send the decision, where `current` is the paused event:

```go
_, err := client.Beta.Sessions.Events.Send(ctx, session.ID, anthropic.BetaSessionEventSendParams{
    Events: []anthropic.BetaManagedAgentsEventParamsUnion{{
        OfUserToolConfirmation: &anthropic.BetaManagedAgentsUserToolConfirmationEventParams{
            ToolUseID: current.ID,
            Result:    anthropic.BetaManagedAgentsUserToolConfirmationEventParamsResultAllow,
        },
    }},
})
```

Ask a person or apply your own rule first, and use the `...ResultDeny` constant when unattended.